**Annotated example: one prompt, two geographies, in the Claude Python SDK**

Under the legacy global routing opt-out, an organization made a single choice and all of its requests were confined to US-based infrastructure. The `inference_geo` parameter is one of two mechanisms that replace it (workspace controls are the other), and it moves the choice down to each API call. This Python script sends the same prompt to Claude Opus 5.6 under both values.

```python
client = anthropic.Anthropic()

for geo in ["us", "global"]:
    response = client.messages.create(
        model="claude-opus-5-6",
        max_tokens=1024,
        inference_geo=geo,
        messages=[
            {"role": "user", "content": "Name three uses for a hash map."}
        ],
    )
    print(f"Inference geo: {response.usage.inference_geo}")
```

*First pass, `"us"`.* Inference runs only on US-based infrastructure. Since Claude Opus 5.6 belongs to the Claude 4.6 and later group, the call is billed at 1.1x the standard rate. All four token categories carry the multiplier: input, output, cache writes and cache reads.

*Second pass, `"global"`.* Inference may run in any available geography. Standard pricing applies, with no 1.1x multiplier.

*The print statement.* The `usage` object reports `inference_geo`, showing where inference ran.

*Swapping the model.* With `claude-haiku-5-5`, the loop works the same way, with one extra pricing point: on Claude Haiku 5.5, prompts over 100,000 tokens have higher prices, and the US-only multiplier is applied to those prices as well.

*Precondition.* Both values must appear in the workspace's `allowed_inference_geos`. In a workspace that permits only `"us"`, the second pass returns a 400 error.